`clips:read:clip`, `clips:delete:clip` and `clips:read:download_clip` are the granular OAuth scopes for working with one clip in Zoom Clips, according to the Zoom plugin's `granular-scopes.md` reference in Anthropic's knowledge-work-plugins repository. The first gets a clip, the second deletes a clip, and the third downloads a clip. The delete endpoint is labeled as a soft delete. Each scope is listed alongside an `:admin` variant: `clips:read:clip:admin`, `clips:delete:clip:admin` and `clips:read:download_clip:admin`.